**How do I tell a fallback model to ignore my request's `thinking` config and just use its own default?**

Set the field to `null` on that model's entry. With the `server-side-fallback-2026-07-01` beta, `null` bypasses the request's value, so the attempt runs with the fallback model's default. Substitute a permitted fallback model for the placeholder:

```json
"fallbacks": [
  {"model": "FALLBACK_MODEL_ID", "thinking": null}
]
```

`max_tokens` is the exception, where `null` is treated as if you hadn't set it. The same mechanism can also fire by accident: a client library that writes unset fields as `null` wipes these settings on all entries. The SDK omits unset fields, so it avoids that problem.